A Statistical Analysis Plan (SAP) is addressed in Section 9 of the NIH/FDA protocol template in Anthropic's clinical-trial-protocol skill. The protocol is asked to state whether there will be a formal SAP, which should be completed prior to database lock and unblinding of the study data. The SAP generally includes additional statistical analysis detail, such as more detail of analysis populations and a summary of statistical strategies. If a separate SAP will be developed, the protocol's statistical subsections can be summarized.